**What kind of credential was submitted, and where may it go?**

Someone reviewing a credential that arrived through a Claude Code agent proxy provisioning link, the one-time link an owner gives a teammate, can learn its kind and permitted hosts from the Compliance API feed (`GET /v1/compliance/activities`). A value like `"basic"` or `"bearer"` appears under `credential_type`. Host name patterns to which the credential may be sent appear in `host_constraint`, an array that is optional. Identifiers for the credential, link and profile sit in `credential_id`, `link_id` and `profile_id`. All of these belong to the activity type `ccr_agent_proxy_provisioning_link_submitted`.